Anthropic's Model Safety Bug Bounty Program restricts what participants can reveal. Without express permission, they may not disclose any jailbreaks or vulnerabilities outside the Program, even resolved ones. The same holds for the testing question set, details about the classifiers and safety mitigations, information about the models being tested, and the identity of other participants. Any other information related to the Program is covered too, apart from what is expressly permitted: the Program's existence and one's own participation.